# Worked example: a defensive Python parser for thread records

A nightly job stores thread JSON from Claude Managed Agents (beta, `managed-agents-2026-04-01`) and flattens it into rows. Its first version read `thread["agent"]["id"]` and `thread["usage"]` directly, and neither is always present.

The `agent` field of a `SessionThread` comes in three shapes. Most threads hold a resolved config snapshot with `id`, `name`, `model`, `system`, `tools`, `skills`, `mcp_servers` and `version`. Advisor threads hold just `{"type": "advisor", "model": ...}`. Agents defined by a workflow or by the coordinator use the `inline` form, which is the session agent's config minus `id`, `version` and `multiagent`, with its own `name`, `description` and `system`.

```python
def to_row(thread: dict) -> dict:
    agent = thread["agent"]
    if agent.get("type") == "advisor":
        shape = "advisor"
    elif "id" in agent:
        shape = "snapshot"
    else:
        shape = "inline"
    usage = thread.get("usage") or {}
    return {
        "thread_id": thread["id"],
        "status": thread["status"],
        "agent_shape": shape,
        "agent_name": agent.get("name"),
        "agent_version": agent.get("version"),
        "run_id": thread["workflow_run_id"],
        "list_cost": usage.get("list_cost"),
    }
```

The advisor test comes first, because an advisor also lacks `id` and would otherwise be labeled inline. The `.get("usage")` call reflects that `usage`, like `stats`, is optional, alongside `id`, `status`, `agent`, `parent_thread_id`, `workflow_run_id` and `archived_at`. A `run_id` of `None` is normal: only threads that belong to a dynamic workflow run have a non-null `workflow_run_id`.

One caution applies to the `list_cost` column. Summing it per session won't reproduce the session total, because that total also covers session running time and each number is rounded separately. The job should store the session-level `usage.list_cost` in its own table and treat it as the authoritative figure.